Counting only the features named in individual rows can understate what a Claude Enterprise custom role grants. The Admin API's `GET /v1/organizations/rbac_roles/{rbac_role_id}/permissions` endpoint reports a blanket grant as a single `organization` permission instead of one row per feature. If the role covers all product features, that row's action is `capability_access_all`. If it covers only stable features, excluding those labeled beta or research preview, the action is `capability_access_all_ga`. An audit script should treat either row as its full described set.